# Reference: FDA Device Resources Used by the Clinical Trial Protocol Skill

Anthropic's `anthropics/healthcare` repository includes the Clinical Trial Protocol skill, whose research instructions give Claude a table of FDA device databases and regulations. Each entry is matched to the question it answers. The resources apply when the intervention being studied is a device.

| Question | Resource |
|---|---|
| What are the device's class and product code? | Product Classification Database |
| What are the classification criteria? | 21 CFR 860 |
| Which predicate devices exist? | 510(k) Database |
| What does a 510(k) require? | 21 CFR 807 Subpart E |
| Are there precedents for a novel device? | De Novo Database |
| How does the De Novo process work? | 21 CFR 860.260 |
| Which Class III devices were approved? | PMA Database |
| What does a PMA require? | 21 CFR 814 |
| Is the device SR or NSR? | 21 CFR 812 |
| Where is trial design guidance? | FDA Clinical Trials Overview page |
| What are the device's identifiers? | GUDID (https://accessgudid.nlm.nih.gov/) |
| What are the quality system requirements? | 21 CFR 820 (QSR) |
| Where are the general device regulations? | 21 CFR 800-1299 |

A pattern runs through the first eight rows. Classification and each of the three pathways, 510(k) (premarket notification), De Novo and PMA (premarket approval), have one database for looking up devices and one regulation for understanding the rules.

The next two rows form the skill's "IDE/Clinical" category, IDE being the pathway under which the skill handles medical devices. SR means significant risk and NSR means non-significant risk. The last three rows are grouped as "Other".